**`plansDirectory`**

`plansDirectory` is a Claude Code setting, added in version 2.1.9, that customizes where plan files are stored. Version 2.1.9 also introduced session URL attribution. That attribution applies to commits and pull requests (PRs) created from web sessions, which were given the URL of the session.